A festival-staffing app's developer has written a "fresh start" routine. If the company ever turns off Anthropic's access reporting and later turns it on again, the routine wipes local verifier state and waits for a new, empty record.

That routine models the wrong behavior. When an organization stops using Access Transparency, its transparency log (beta), the append-only signed record of access events, is untouched. Nothing gets deleted, and the Compliance API endpoints under `/v1/compliance/transparency_log/` keep serving it. A disenrolled organization's log does not fall into the "no log to read" case that returns `404`.

If Access Transparency is enabled again, the existing log carries on under the same origin string, `axt.anthropic.com/<organization UUID>`, which never changes for the life of the organization. The verifier should hold on to its last verified checkpoint, the signed statement of the log's contents, through the pause.